**My agent on the Claude API keeps adding large images turn after turn, and the requests keep getting heavier. Is there a feature for that?**

Use the Files API. For Claude API conversations that accumulate many large images, it keeps request payloads small regardless of history length.

The limit to watch is the Claude API's 32 MB request size. Tool results stay in the conversation, so a tool that returns images adds to later requests. The Claude Cookbook's zoom tool, which returns magnified crops of an image when Claude asks, faces this problem: a few PNG crops of a detailed chart, each filling the model's image budget, can pass 32 MB. It returns JPEG crops for that reason and points to the Files API for conversations that collect many large images.